On her first day with a new team, Adaeze is asked to get the Java sample chatbot with web search onto her machine. She knows it lives somewhere in a large examples repository but has no idea which folder or which credentials it wants.

The sample is the Spring AI client example for the Model Context Protocol (MCP), which pairs Claude with the Brave Search MCP server. She clones the repository, enters the `brave-chatbot` folder, and exports two keys:

```bash
git clone https://github.com/spring-projects/spring-ai-examples.git
cd spring-ai-examples/model-context-protocol/web-search/brave-chatbot
export ANTHROPIC_API_KEY='your-anthropic-api-key-here'
export BRAVE_API_KEY='your-brave-api-key-here'
```

The first variable holds her Anthropic API key and the second her Brave Search API key. Both `ANTHROPIC_API_KEY` and `BRAVE_API_KEY` must be kept secure. With those set, the project is ready to build.